**Design note: where a weekly report should live if people will search for it (Claude Enterprise, CMEK)**

*Context.* A sales operations group in a Claude Enterprise organization with a customer-managed encryption key (CMEK) produces a weekly summary through a scheduled task that runs in the cloud. Managers want to find old summaries by typing a product name that appears in the body.

*Constraint.* Cowork sessions in the cloud aren't indexed, and cloud runs of scheduled tasks are among them. Search compares a query with their titles only, so a product name mentioned inside a run doesn't surface it. Chats and project files differ: those added or updated after the key takes effect are indexed under the organization's key.

*Option A: leave summaries in the cloud runs.* Managers can locate a run only by words in its title.

*Option B: also save each summary as a project file.* Once the key is in effect, new files are indexed under it.

*Decision.* Option B, because managers need more than a title match.

*Known gaps.* A saved file can still be absent from results because of timing:

- Content added on the day the key was added might be missing from search.
- This organization added its key before December 10, 2026, so content added from key setup until that date might be missing as well.

In both cases, the content might stay missing until it's next updated.

*Support guidance.* When a manager reports an empty result, first establish what they are looking for. For a cloud session, the cause is title-only matching. For a project file, check whether it was added during one of the two periods above, which is a possible explanation for its absence.